**Once our ED signs the Claude use policy, are we done? Annual review, maybe?**

Plan to revisit it much earlier than a year out. The example nonprofit AI use policy in Claude Academy's tutorial commits to a review in 90 days. Two events bring that forward: Anthropic changing how it handles data, or your organization connecting a new system that holds client information.

The same closing section records who is accountable. It gives the name and title of the policy owner, the name and title of the Claude account's Primary Owner (the one-per-organization role, usually held by whoever set up the account), and the executive director who approved the policy, with the approval date.